**Q: We pay for Claude already. Doesn't that mean we automatically get the Salesforce plugin?**

No, a paid plan is only one of the conditions. Salesforce in Claude, the Salesforce-built plugin that connects your Salesforce data and workflows to Claude, is available in beta on all paid Claude plans. Access is limited to organizations that Salesforce approves through its beta sign-up, though.

Paying for Claude covers the plan requirement, whichever paid plan you're on, and the approval decision belongs to Salesforce. To start the process, an admin on your Salesforce account fills out the access request form through AgentExchange and, once accepted, receives an email with a link to setup instructions.